A real estate analysis tool has Claude crunch uploaded CSV files and draw charts in a sandbox. When the developer adds the newer web lookup tools so that Claude can also research neighborhoods, the Claude API rejects the request.

The conflict is between tool versions. Alongside web search or web fetch versions dated `_20260209` or later, the API rejects code execution versions older than `code_execution_20260120`. An application that needs code execution for its own purposes, such as data analysis, file processing or visualization, must include `code_execution_20260120` or later next to those web tools. Updating the old declaration gives a valid combination:

```json
{
  "tools": [
    { "type": "code_execution_20260120", "name": "code_execution" },
    { "type": "web_search_20260318", "name": "web_search" },
    { "type": "web_fetch_20260318", "name": "web_fetch" }
  ]
}
```